`/privacy-legal:matter-workspace` is a skill in the privacy-legal plugin of Anthropic's claude-for-legal repository. It takes one of five subcommands, three of which need a slug, the short identifier of a matter:

```
/privacy-legal:matter-workspace new <slug>
/privacy-legal:matter-workspace list
/privacy-legal:matter-workspace switch <slug>
/privacy-legal:matter-workspace close <slug>
/privacy-legal:matter-workspace none
```

`new` creates a matter workspace and runs a short intake, `list` shows matters with their status and active flag, `switch` sets the active matter, `close` archives a matter, and `none` detaches from any active matter so that work happens at practice level only.